**"Antagonistic research" at Garner Health means a human reviewer attacks the agent's finished code, right?**

No, on both counts: the agent does it, and it comes before implementation. "Antagonistic research" is the name that Evan Magnussen, platform engineering manager at Garner Health, gives to one stage of the company's standardized software development lifecycle in Claude Code. During that stage the Claude Code agent pressure-tests its own assumptions. It follows the steps in which the agent explores its available context and commits context files to the repository, and only after it does the agent move on to implementation. Anthropic reported the term in its August 7, 2026 article "Running auto mode in production."